An encrypted dump and its key file sit on a workstation at a car-rental comparison site, and the developer wants proof that they load before Monday's upgrade.

With self-hosted Claude Managed Agents on Kubernetes, a database administrator first connects to the `postgres` database and creates a second database. The names come from the deployment's connection string:

```sql
CREATE DATABASE <database>_restored OWNER <role>;
```

The developer then decrypts the backup with `age` (version 1.4.0 or later) and pipes it in, using real paths for the backup and its backup key and a connection string whose database is `<database>_restored`:

```bash
age -d -i cma-backup.agekey cma_server-<old-version>.dump.age \
  | PGSSLMODE=require pg_restore -d '<connection-string-for-restored-database>' --no-owner --exit-on-error
```

The `pg_restore` on the workstation must have the same major version as the database server. A load with no error is a pass. No server should be started on this database, and it is deleted afterward.